**I've heard Zoom only has a React example for its Meeting SDK. We're an Angular shop, so are we on our own?**

That's mistaken. Zoom publishes Meeting SDK samples for several front-end setups, and the Zoom plugin in Anthropic's `knowledge-work-plugins` repository lists four of them as official samples under `github.com/zoom`. For your team, `meetingsdk-angular-sample` is the Angular integration sample. The React one you heard about is `meetingsdk-react-sample`. Vue.js developers have `meetingsdk-vuejs-sample`, and anyone working without a framework can use `meetingsdk-javascript-sample`, which is written in vanilla JavaScript.